Every new screen in Malik's app looks slightly different from the last one, with its own spacing and its own arrangement of headings. He is a solo frontend developer, and he has been writing long descriptions of his layout to Claude Code in the hope of getting a match.

A shorter route is to point Claude Code at a reference. When the prompt names an existing file, test, or pattern to match, the new code stays consistent with what the project already has. His profile page already shows the layout he likes, so he names it:

```text
add a settings page that follows the same layout as the profile page
```

The reference does not have to be a page. For a new test, Malik could name an existing test, and for a new handler he could name one that is already implemented.